**`managed.policies` example: setting the stream idle timeout**

`managed.policies` in the Claude apps gateway's `gateway.yaml` holds the policies that deliver Claude Code settings. This pattern sets `CLAUDE_STREAM_IDLE_TIMEOUT_MS` in a `match: {}` policy keyed `cli`, writing the value as a quoted string:

```yaml
managed:
  policies:
    - match: {}
      cli:
        env:
          CLAUDE_STREAM_IDLE_TIMEOUT_MS: "1800000"
```

If this would be the gateway's first policy that delivers settings, note that by default it turns off most MDM and `managed-settings.json` settings.